**For the second request, after my tool has run, I figured I could send only the result, since Claude already saw the tool definitions and the question. Correct?**

No. The follow-up request to the Claude Messages API repeats the same `tools` array and carries the conversation so far. Its `messages` run in order: the original user message, the assistant message with its `text` and `tool_use` (tool call) blocks, then a user message with the `tool_result` (tool output) block. The body looks like this:

```json
{
  "model": "claude-opus-5-6",
  "max_tokens": 16000,
  "tools": [{
    "name": "get_weather",
    "description": "Get current weather for a location",
    "input_schema": {
      "type": "object",
      "properties": {
        "location": {"type": "string", "description": "City name"}
      },
      "required": ["location"]
    }
  }],
  "messages": [
    {"role": "user", "content": "What is the weather in Paris?"},
    {"role": "assistant", "content": [
      {"type": "text", "text": "Let me check the weather."},
      {"type": "tool_use", "id": "toolu_abc123", "name": "get_weather", "input": {"location": "Paris"}}
    ]},
    {"role": "user", "content": [
      {"type": "tool_result", "tool_use_id": "toolu_abc123", "content": "72°F and sunny"}
    ]}
  ]
}
```